A developer building a personal scheduling assistant wants a separate place for each customer's sign-in secrets, along with some way to tell later which customer a given store belongs to. Her first plan was one shared table of tokens keyed by user.

Claude Managed Agents, a beta feature of Claude Platform, provides vaults: containers that hold credentials a session can use. In the Ruby SDK she creates one per customer, giving it a readable `display_name` and recording her own user ID in `metadata`:

```ruby
require "anthropic"

client = Anthropic::Client.new

vault = client.beta.vaults.create(
  display_name: "Alice",
  metadata: {external_user_id: "usr_abc123"}
)
puts vault.id # "vlt_01ABC..."
```

The returned `vault.id` begins with the prefix `vlt_`. The `external_user_id` key in `metadata` ties that vault back to the account in her application.